**The `/agents` wizard was removed**

The `/agents` wizard was removed from Claude Code in version 2.1.198, dated July 1, 2026. Two ways of handling subagents were given in its place. A user could ask Claude to create or manage subagents, or could edit the contents of the `.claude/agents/` directory directly.